To pause one overdue client, an operator at a veterinary-supplies catalog chatbot vendor suggests disabling the encryption key that protects the retained records for the US region.

That would hit far more than one client. With Enterprise Frontier Safeguards (EFS, beta) on Claude Models on Google Cloud (Google managed), all end customers in a platform's project share its bucket and its key for each region. When either becomes unavailable, every end customer who uses it is affected, and nobody else is.

A key outage acts quickly and broadly. Within about an hour, the affected customers' requests can be refused, and this applies to any Claude model, not only the ones that EFS covers. The refusals can continue until the key works again.